# Worked example: reading three Claude Code runner activities

An operator of a self-hosted Claude Code runner pool pulls recent entries from the Compliance API feed (`GET /v1/compliance/activities`). Here are three of them, trimmed to a few fields, with placeholder `jti` values:

```json
[
  {"type": "claude_code_runner_deleted",
   "runner_id": "ccrunner_01HX...", "runner_pool_id": "ccpool_01HX..."},
  {"type": "claude_code_runner_pool_secret_minted",
   "jti": "<jti-1>", "runner_pool_id": "ccpool_01HX..."},
  {"type": "claude_code_runner_pool_proxy_key_minted",
   "jti": "<jti-2>", "runner_pool_id": "ccpool_01HX..."}
]
```

**First entry.** Runner `ccrunner_01HX...` was forcibly removed from its pool. Its assigned sessions were returned to the pool queue. Any session that had already been requeued repeatedly was marked stuck and was not requeued again, which can explain a session that never came back to the queue. The pool ID is present here, but `runner_pool_id` is optional on this activity type.

**Second entry.** A registration key was minted for the pool. Runners present this key when they join. The activity can also include `expires_at` and `label`, both optional.

**Third entry.** An administrator minted an agent proxy key. A customer-run agent proxy exchanges this key for short-lived proxy tokens. It cannot register runners, so of the two keys only the one in the second entry could bring a replacement runner into the pool.

**What the operator keeps.** The third entry's `jti` is the proxy key's JWT `jti` claim and its unique identifier, usable to revoke that key later. Its `runner_pool_id` shows which pool the key was minted for, and the optional `expires_at` date-time, when present, shows when the key expires. Neither mint activity holds the key's value, because the key itself is never recorded.